Customer service triage, internal knowledge retrieval and routine data validation are natural places for a financial organization to introduce AI agents, since people stay in the verification loop. They illustrate a broader rule for early adoption: look for processes that humans already oversee, or where imperfect automation would have only minimal consequences. Anthropic describes these as "high-impact, low-risk targets" in "Building AI agents for financial services," an article dated October 30, 2025.